**Q: If `crm-autopilot` logs an email thread to HubSpot, it pastes the whole conversation into the record, doesn't it?**

No, it logs a summary. On its email path, the `crm-autopilot` skill in Anthropic's Small Business plugin creates a HubSpot Email engagement, the activity type `EMAIL`, and sets three fields. `hs_email_subject` holds the thread subject. `hs_email_text` holds a summary, not the full thread. `hs_timestamp` is the time of the latest message. The engagement is associated with the contact or contacts and with the deal.